A learning and development specialist has been asked to plan training for a company-wide AI launch and to estimate how long it could take. She wants a concrete precedent.

Anthropic's case study on Cyera supplies one. After a brief pilot to iterate on feedback from cross-departmental leaders, Cyera's AI team rolled out Claude Cowork to the entire company, roughly 1,500 people, in 17 days. The case study credits several efforts for rapid adoption: a full day of livestreaming that showed the tool's capabilities, office hours twice a week, and 20 dedicated sessions for specific departments. It also credits close partnership with the data and RevOps teams, whose involvement was meant to make sure Cowork provided actual value to a wide range of employees.